**Q: My client secret script for Claude Desktop on 3P prints a friendly "fetching secret…" line before the JSON, and now the MCP server won't connect. What exactly does the script have to do?**

That extra line is the problem. The script set in `oauth.clientSecretHelper` on a `managedMcpServers` entry must write exactly this to standard output, with no other keys or lines:

```json
{"clientSecret": "…"}
```

Any other output stops the server from connecting. The script must also exit with code `0` within 30 seconds.

Claude Desktop on 3P runs it with no arguments, and it does so repeatedly: each time the server connects and each time the sign-in is renewed in the background. Because of those background runs, choose a script that does not prompt the user.